**Requesting audit events from a time window in Claude for Government**

A collector that needs only the events between two moments can give the Claude for Government Compliance API a lower and an upper bound, expressed as epoch seconds or as RFC 3339 timestamps. Anyone assembling the URL directly has to encode the `+` of an offset as `%2B`. Neither bound is required. The earliest time goes in `since` (or `created_at.gte`) and the latest in `until` (or `created_at.lte`). Collectors that need the boundary itself excluded can send `created_at.gt` and `created_at.lt`.